A data analyst at a logistics firm topped up his individual Claude account with a prepaid balance before a busy reporting season. The season ended with part of that balance unspent, and now his manager has asked him to turn the account into a shared one for the department. He considers delaying until he has used up the remainder.

He doesn't have to wait. The balance is prepaid usage credits, and during an in-place upgrade to the Claude Team plan, any prepaid usage credits on the individual account are refunded.

An in-place upgrade converts the existing organization into a Team organization with the same organization ID. It is the default at claude.ai/upgrade when the "Keep your personal account separate" checkbox appears and is left unchecked. If the checkbox doesn't appear, as with Apple App Store subscriptions, paused plans or unsupported currencies, a separate Team plan is created instead.